An unfamiliar command is a reason to hold back while importing an export file into Claude Desktop on third-party (3P). The import shows at most five local MCP servers along with the commands they run, and the app attempts to launch all of them immediately once the user clicks **Add**. Choosing **Don’t add** skips them without stopping the remainder of the import. Another import of the same zip file brings in any servers still outstanding, which the final screen lists as **Local MCP servers not imported yet**.